**Is the work ID alone enough to cancel a runaway item?**

*Python SDK, Claude Managed Agents, self-hosted. I have the ID and expected a one-argument call.*

No, `stop` takes the environment ID as well:

```python
import anthropic

client = anthropic.Anthropic()
client.beta.environments.work.stop(work_id, environment_id=environment_id)
```

The REST route has both identifiers in its path: `POST /v1/environments/{id}/work/{work_id}/stop`, sent with the `managed-agents-2026-04-01` beta header. What comes back is `work.state`.

Stopping is a control-plane operation, which means it authenticates with `x-api-key` instead of the environment key your worker polls with. Run this code somewhere other than the worker host, because setting `ANTHROPIC_API_KEY` there hands an organization-scoped credential to agent tool calls.